**A budget bar above the message box that changes color**

Green (ANSI 32) below 70%, yellow (33) from 70%, and red (31) from 90%: these thresholds color a ten-square budget bar in Claude Desktop on third-party (3P). With `410 500` as data, meaning dollars used and then the limit, the output is `■■■■■■■■□□ 82% of $500 used this month`. A scheduled job that you run must refresh those numbers, and no line shows if they aren't two whole numbers. This is the macOS and Linux sample status line script, which loads them from `/opt/example/budget.txt`:

```sh
BUDGET_FILE=/opt/example/budget.txt
[ -r "$BUDGET_FILE" ] || exit 0
read -r used limit < "$BUDGET_FILE"
case "$used" in ''|0?*|*[!0-9]*) exit 0 ;; esac
case "$limit" in ''|0*|*[!0-9]*) exit 0 ;; esac
```